Each time a fitness app's workout-plan agent starts, the on-call developer would like a clickable address in the team chat instead of a bare identifier. Claude Managed Agents provides a trace link for each session, built from the `session.id` returned by `client.beta.sessions.create` in the Ruby SDK. The basic form is:

```ruby
puts "Trace: https://platform.claude.com/workspaces/default/agents/sessions/#{session.id}"
```

The `default` segment is right only for an API key in the Default workspace. The fitness app's key belongs to another workspace, so that segment has to be swapped for the workspace ID. Keeping the ID in the app's own configuration makes this a small change:

```ruby
workspace_id = ENV.fetch("WORKSPACE_ID", "default")
puts "Trace: https://platform.claude.com/workspaces/#{workspace_id}/agents/sessions/#{session.id}"
```

`WORKSPACE_ID` is a variable name chosen by the app, and the session must be created before the link can be built.